**Q: My understanding is that a Plugin installation setting in the Claude API is all or nothing: you can only set it for the entire organization. True?**

That is mistaken. An installation setting says which members an organization-owned Plugin is for, and it can apply to the whole organization or to one RBAC Group, a group of users in the Claude Enterprise tenant. Set Plugin Installation Setting sets or changes it:

```
POST /v1/organizations/plugins/{plugin_id}/installation_settings/{target}
```

Remove Plugin Installation Setting uses the same path with a different method:

```
DELETE /v1/organizations/plugins/{plugin_id}/installation_settings/{target}
```

The `DELETE` call removes the Plugin's own installation setting, again either for the whole organization or for one RBAC Group.